**Q: The Craft plugin for Claude has matching create, move and delete tools for both documents and folders, correct?**

Not for both. The Craft plugin's listing on the Claude Marketplace shows four document tools: `documents_list`, `documents_create`, `documents_move` and `documents_delete`. For folders it shows a single tool, `folders_list`. So create, move and delete appear under the `documents_` prefix, while list is the one action that both prefixes share. The listing's description does say that the plugin's persistent workspace lets Claude "organize everything into folders", but `folders_list` is the only one of the 24 listed tools named for folders.